The argument to `/claude-api build-eval` answers the opening question of the eval-building interview in the `claude-api` skill, which asks what the user wants to measure in their Claude-powered app:

```
/claude-api build-eval the meeting notes summarizer
```

Here Claude takes the summarizer as the thing to evaluate and confirms that with the user instead of asking from scratch. With no argument, the interview begins by asking which use case or feature needs evaluating.